**Q: New to all this. Is there some way my terminal can tell me whether Claude Code is busy or needs me, without my staring at the window?**

There is, if your terminal cooperates. Claude Code 2.1.295 added support for the Program Status Protocol, also identified as OSC 7501. A terminal that implements this protocol can display which of three states Claude Code is in: working, waiting on you, or done. The condition matters. Claude Code supplies the status, but showing it is the terminal's job, so only terminals that implement OSC 7501 can surface it. Check whether the terminal you use supports the Program Status Protocol before expecting to see anything.